**Found an orphan Claude user profile that none of our customer records point to. Is this a bug on our side, and do we have to clean it up?**

A timeout is one possible cause. The Claude SDK can retry a request that times out, so a single create call to `POST /v1/user_profiles` can leave two user profiles behind. The extra one is harmless, and you can delete it.

Store and send only the ID in the response your code received:

```python
client = anthropic.Anthropic()

profile = client.user_profiles.create(
    access_type="passthrough",
    external_user_details={"reference_id": "cust-8f2a1c", "country": "US"},
)

print(profile.id)
```

In this Python example, `profile.id` is the value to save on the customer record. Have your service instances read it from there.